Microsoft Purview sensitivity labels, also called MIP labels, are the classifications (such as Confidential) that organizations apply to files with Microsoft Purview Information Protection. Anthropic's Compliance API shows the labels carried by Word, Excel, PowerPoint, and PDF files that members upload to a claude.ai chat or project. The values reflect the file as it was at upload. Anthropic reads each label out of the file itself, which means nothing has to be set up in Microsoft Purview. The feature is in beta for Claude Enterprise organizations.